Hiroshi automates provisioning for a hotel group. His ticket lists two jobs in Zoom: hand out some numbers and take others back, and add a batch of numbers that his team has labelled BYOC.

Both jobs belong to the Phone Numbers tag of the Zoom Number Management API, though neither uses the `/number_management/numbers` path. The Zoom plugin in Anthropic's `anthropics/knowledge-work-plugins` repository lists them this way:

```
PATCH /number_management/allocation     AllocateNumber
POST  /number_management/byoc_numbers   AddBYOCPhoneNumber
```

A PATCH to `/number_management/allocation` both allocates and unallocates phone numbers, so one operation, `AllocateNumber`, covers the two directions. A POST to `/number_management/byoc_numbers` adds BYOC phone numbers through `AddBYOCPhoneNumber`. Hiroshi sends both to the base URL `https://api.zoom.us/v2` and checks each operation's exact scopes on its Zoom API Hub page first.